**Update Agent URL on Claude Platform on AWS**

Update Agent, the beta Managed Agents call that edits an existing agent, uses this address on Claude Platform on AWS:

```
https://aws-external-anthropic.$AWS_REGION.api.aws/v1/agents/$AGENT_ID
```

Here `$AWS_REGION` stands for the AWS region and sits inside the host name, between `aws-external-anthropic` and `api.aws`. `$AGENT_ID` is the unique identifier of the agent being updated. The path `/v1/agents/$AGENT_ID` matches the one used at `api.anthropic.com`.